Mei keeps the inventory of software for a university library. A colleague has asked to add a computation service to Claude, and Mei's record needs the exact name of every tool that comes with it.

The service is the Wolfram MCP Server, and its listing in the Claude Marketplace shows three tools:

- `WolframContext`
- `WolframLanguageEvaluator`
- `WolframAlpha`

Each name is written as one word, and each begins with "Wolfram". The tool name `WolframAlpha` has no vertical bar, while the product is written Wolfram|Alpha. That product is one of the two that the server integrates, the other being Wolfram Language, and together they provide access to curated data and sophisticated algorithms. Mei copies the three identifiers into her record exactly as they are spelled on the Wolfram listing.